**Who decides on weaker material when research comes back thin**

Accepting lower-confidence sources in a feature risk assessment is a lawyer's decision. For that reason, when the configured legal research tool turns up little or nothing on a needed regime or precedent, Claude's instruction is to say what the search found and go no further. Patching the hole with web search or model knowledge is off limits unless Claude asks first. The product-legal plugin in Anthropic's claude-for-legal repository sets this out in its feature-risk-assessment skill under the name "No silent supplement."